One file remains the whole deliverable for a client meeting, even when the advisor asks for more analysis afterwards. Accepted follow-ups are revised into it, landing in Talking Points or in Portfolio Review's Further reads block, with no appended section and no separate document. Follow-ups that were not accepted are not run, and a refusal or silence leaves the file unchanged, without any pending marker. This handling is prescribed by `/pre-meeting`, the review-preparation skill in Anthropic's Claude for Financial Advisors plugin.